The Linked billing button is the control that Claude Platform OAuth provides so that a user can approve Linked billing from inside an application. It reads "Link your Claude organization", and its `href` leads to the route on the application's back end that starts the approval. Claude Platform OAuth is in beta, so its behavior can change and it might not be suitable for production use. Anthropic's sample uses `/claude/billing/link` as that route, shown here with the logo left out:

```html
<a class="claude-button" href="/claude/billing/link">
  <!-- inline SVG of the Claude logo -->
  Link your Claude organization
</a>
```